Imagine a Claude API request whose effort, task budget or `thinking` value isn't supported by the model that would retry it after a refusal. The outcome depends on the beta. With `server-side-fallback-2026-06-01` you get a 400 error until you set the whole field on that model's `fallbacks` entry. With the other beta there is no error, and the model's default is used. That beta prefers an entry's own value, then a supported value from the request, for `output_config.effort`, `output_config.task_budget`, `thinking` and `speed`. Its name is `server-side-fallback-2026-07-01`.